**What does the math-olympiad plugin look for when it cleans up a proof?**

The math-olympiad skill, in Anthropic's claude-plugins-official GitHub repository, runs a presentation pass: after a proof is verified correct, a fresh agent finds the cleanest way to state it. The reference file for that pass, `presentation_prompts.md`, gives this presentation agent seven anti-patterns to flag and fix. They are discovery-order exposition, overkill constructions, proof by intimidation, unnecessary generality, orphan lemmas, unlabeled case splits and missing signposts. They concern how the argument reads, since the agent is handed a proof that is already correct and is told that checking it is not its job.